**Who picks the default key on our Google Cloud Storage bucket?**

*New to this. I applied the setup file for Enterprise Frontier Safeguards customer-owned storage, and the bucket already has a default encryption key. Am I supposed to replace it with one of ours afterward?*

No, leave it as it is. On Google Cloud Storage, the setup file sets the bucket's default key, and it shouldn't be changed. Anthropic compares the default key with the one the bucket had when you activated it, and it repeats that comparison each time you attach the bucket to a workspace. A mismatch makes the Claude Admin API attach request fail with a 400 error. If you want a different key, contact your Anthropic account team first. Enterprise Frontier Safeguards is in beta.